**Q: For an architecture review I have to state who runs the "Google managed" Claude option and how far its API drifts from Anthropic's. Short version?**

Google runs it. Claude Models on Google Cloud (Google managed) is operated by Google as part of Google Cloud's Agent Platform, and it is one of two Google Cloud offerings for Claude, so use the full name in your review to avoid confusion.

The drift is small. A request is nearly identical to a Messages API request, with two main differences:

1. **Where the model is named:** the endpoint URL carries it, so a cURL body has no `model` field.
2. **How the version is passed:** cURL sends `anthropic_version` in the body instead of as a header.

Teams using the Anthropic SDK get both differences handled for them.